**Optional headers of List Service Accounts**

`anthropic-version` and `anthropic-beta` are the two optional headers that List Service Accounts accepts. This endpoint is `GET /v1/organizations/service_accounts` in the beta organization API of the Claude API. The `anthropic-version` header is a string, and the documented example sends `2026-10-21`. The `anthropic-beta` header is an array of `AnthropicBeta` values.

```bash
-H 'anthropic-version: 2026-10-21'
```